Two teams at an airline each have a Claude Enterprise MCP tunnel: one for crew scheduling, one for maintenance records. The scheduling install was accidentally set up with the maintenance tunnel's ID. After the correction, the scheduling lead proposes wiping every token and certificate entry on both tunnels for a fresh start.

That plan breaks two rules of the cleanup. First, a certificate authority (CA) is revoked only on the wrong tunnel, which here is maintenance. The scheduling tunnel, being the correct one, keeps its CA. Second, each token or CA that one of the wrong tunnel's installs still uses must be kept, so whatever the maintenance installs rely on stays in place.

The CA rule has a direct consequence: revoking a CA makes requests fail immediately on any install still using it, until an Owner adds it again or it is replaced.